`ILiveTranscriptionMessageInfo` is the object that carries a live transcription message in the Zoom Video SDK for Windows. The partner-built Zoom plugin in anthropics/knowledge-work-plugins documents five of its methods. `getMessageContent()` returns the transcribed text as `const zchar_t*`. `getSpeaker()` returns the speaker's `IZoomVideoSDKUser*`. `getTimeStamp()` returns the message timestamp as `unsigned long long`. `getMessageType()` returns a `ZoomVideoSDKLiveTranscriptionOperationType` that shows whether the result is interim or final. `getMessageID()` returns a unique message ID as `const zchar_t*`.

```cpp
IZoomVideoSDKUser* speaker = info->getSpeaker();
const zchar_t* text = info->getMessageContent();
msg.timestamp = info->getTimeStamp();
```